`skills/oauth/references/granular-scopes.md` is a reference file in the Zoom plugin, which lives at `partner-built/zoom-plugin` in Anthropic's knowledge-work-plugins GitHub repository. The file maps Zoom API endpoints to their granular OAuth scopes. For the Zoom Events groups Tickets, Video On-Demand and Video On-Demand Registrations, and for the Zoom Mail groups Drafts, History, Labels, Mailbox, Messages, Messages.Attachments and Settings, every endpoint row gives two scopes. One is a base scope and the other is the same string with `:admin` appended, as in `email:read:msg` and `email:read:msg:admin`.